From a shell, a Claude Enterprise administrator can clear an organization-owned Plugin's installation setting with a single DELETE request. The command sends the `anthropic-version` header and passes an Admin API key with the `write:plugins` scope as a bearer token:

```bash
curl https://api.anthropic.com/v1/organizations/plugins/$PLUGIN_ID/installation_settings/$TARGET \
    -X DELETE \
    -H 'anthropic-version: 2026-10-21' \
    -H "Authorization: Bearer $ANTHROPIC_API_KEY"
```

Set `$PLUGIN_ID` to the Plugin's ID and `$TARGET` to `organization` or an RBAC Group's ID. The Claude API endpoint that this command calls is Remove Plugin Installation Setting.